**Exercise set: creating platform clients with the Anthropic PHP SDK**

The Anthropic PHP SDK provides a separate client class for each cloud platform that offers Claude. Some are created with `new`, and others with a static constructor, a class method that returns the client. Try each exercise before reading its answer.

**Exercise 1.** A PHP application must call Claude on Microsoft Foundry. Name the class and the call.

*Answer:* The class is `Anthropic\Foundry\Client`, and the call is `::withCredentials()`.

**Exercise 2.** Which platform client offers a choice of two static constructors?

*Answer:* `Anthropic\Bedrock\Client`, for `bedrock-runtime` (the `InvokeModel` API), works with `::fromEnvironment()` or `::withCredentials()`. The Vertex client uses the first of these and the Foundry client the second.

**Exercise 3.** Write the line that builds a `bedrock-mantle` client from a `$region` variable.

*Answer:* This Bedrock class is instantiated directly:

```php
$client = new Anthropic\Bedrock\MantleClient(awsRegion: $region);
```

**Exercise 4.** One service uses the Google managed Claude offering on Google Cloud and another uses the Anthropic managed one. How does their setup differ?

*Answer:* The first calls `::fromEnvironment()` on `Anthropic\Vertex\Client`. The second uses `new` with the beta `Anthropic\GoogleCloud\Client` and installs `google/auth`, the extra package (soft dependency) that this client requires.

**Exercise 5.** Two beta clients accept `workspaceId:` in their constructors. Identify them and the environment variable that each accepts as an alternative.

*Answer:* `Anthropic\Aws\Client`, for Claude Platform on AWS, pairs with `ANTHROPIC_AWS_WORKSPACE_ID`. `Anthropic\GoogleCloud\Client` pairs with `ANTHROPIC_GOOGLE_CLOUD_WORKSPACE_ID`.